Where does the cluster keep the certificates? A new hire at a freight insurance broker, asked to verify the one behind Claude's access to claims tools, has searched the repository and found no files.

On a Helm install of a Claude Enterprise MCP tunnel, both items live in the `mcp-tunnel` Secret: `ca.crt` holds the stored certificate authority (CA), and `tls.crt` holds the server certificate. Switching to a CA that setup added starts by exporting the CA to a local file:

```bash
kubectl -n mcp-tunnel get secret mcp-tunnel -o jsonpath='{.data.ca\.crt}' | base64 -d > ca.crt
```

Look at the current directory first, because this command overwrites any `ca.crt` that is already there. The exported file then serves as `-CAfile` for `openssl verify`. An install with another name uses that name in place of `mcp-tunnel`, and a research preview tunnel must be on release 3.0.0 or later.